**What appears before the answer**

Imagine a recipe-planning tool on the Claude API that fills its reply area in two steps. Text summarizing Claude's thinking shows up at the start, growing as it comes in. Claude's answer is shown next. This ordering, with the thinking summary ahead of the answer, matches what Anthropic demonstrates in a Claude Platform thinking example, and the name of that example is "Streaming thinking summaries."